Aiko, a game developer, asked Claude Code to rework her inventory system. Midway through the work she added a note about item stacking, and the edits that followed broke saving. In the `/rewind` menu her note is marked **No code restore**, meaning it has no checkpoint, or restore point, of its own.

She undoes those edits from the turn's first prompt:

1. Run `/rewind`.
2. Select the prompt that started the turn, the inventory request.
3. Choose **Restore code** to keep the conversation, or **Restore code and conversation** to revert both.

Either choice reverts Claude's file edits from the whole turn. That includes the inventory edits made before her note arrived, so Aiko should expect to lose that earlier work along with the broken part.